**Fixing "command not found" from a Claude Code hook**

When a Claude Code hook fails with "command not found", change the way its `command` points to the script. Write out an absolute path, or build the path from `${CLAUDE_PROJECT_DIR}`. If you would also like to stop dealing with shell quoting altogether, have Claude Code launch the script directly with no shell in between. That mode is called exec form, and you turn it on by putting this field on the hook:

```json
"args": []
```